**The `%23` suffix on the `marketplace` value**

In the Claude Code VS Code extension's `install-plugin` URL, `%23` followed by a branch or tag name pins the marketplace to that branch or tag. It goes at the end of the `marketplace` value and applies to marketplaces outside the `anthropics` GitHub organization. In this pattern, `my-plugin`, `owner/repo` and the branch name `stable` are placeholders for your own values:

```text
vscode://anthropic.claude-code/install-plugin?plugin=my-plugin&marketplace=owner/repo%23stable
```